Technical Foundation and Production Readiness are the first and third phases of the four-phase timeline template in Anthropic's financial services guide to building autonomous AI agents. The milestones for Technical Foundation are Bedrock setup in a production VPC with security controls per FFIEC guidelines, Claude model access and testing, and MCP server deployment for 1-2 data sources. Those for Production Readiness are an information security review, a model risk assessment (SR 11-7), business continuity planning and a controlled production release.